PDF documents for Claude API citations can be delivered in three ways, each with its own `source` type inside the `document` block. Base64-encoded data uses the type `base64`, a URL uses the type `url`, and a file uploaded through the Files API uses the type `file` with a `file_id`. The API extracts the PDF's text and chunks it into sentences for citing.